An IT administrator is filling in an internal inventory of the tools her developers want to install. Her form has two blanks left for a testing connector: which companion software goes with it, and where its data lives. The Claude marketplace listing for TestChimp MCP fills both. On companion software, the listing says that TestChimp MCP works best with the TestChimp Claude Code plugin, so her developers who use Claude Code have a matching plugin to pair with it. On location, the listing states that data is hosted in the US. She records the TestChimp Claude Code plugin as the recommended pairing and the US as the hosting location, both as claims made by the TestChimp MCP listing.